**Missing virtual machine packages for Cowork on Linux**

Installing the Claude desktop app on Linux (beta) with `--no-install-recommends`, or on a minimal image that skips recommended packages, leaves out the software that hosts the virtual machine for Cowork, the feature for longer agentic work. An arm64 machine needs `qemu-system-arm`, `qemu-efi-aarch64` and `virtiofsd`, while an x86_64 machine needs `qemu-system-x86`, `ovmf` and `virtiofsd`. On Ubuntu 22.04, where no `virtiofsd` package exists, a copy bundled with the app takes its place. When these QEMU and UEFI firmware packages are absent, the app reports "Cowork requires QEMU" and shows the `apt install` command to run. Run it and restart the app afterward.